Better signals and responses for crisis, delivered inside the interface students already used, was how one K-12 company introduced its safety moderation layer; students were not given a separate, bespoke tool. The tutoring tools, study tools and chatbots that students interact with there are among the experiences powered by Claude. This account comes from Keanon O'Keefe, Senior Product Manager for AI Trust, Safety, and Quality at MagicSchool.